A data analyst wants Claude Code to work on files that live on a shared office workstation. Her SSH connection in Claude Desktop gets past the login, then shows `Remote setup failed`. She assumes her password is wrong and starts resetting it.

The password isn't the cause. This message means that the SSH login worked, but Claude Desktop couldn't copy Claude Code to `~/.claude/remote/` on the remote machine, or couldn't start it there. Three other messages mean the same thing: `Setup didn’t finish`, `Couldn’t set up Claude Code on <host>` and `Claude Code won’t start on <host>`, where `<host>` is the machine's name.

Her next move is to select **View details** on the error card and look for a code in square brackets. `[CLI_UNRESPONSIVE]` and `[LINE_NOT_RUN]` have their own steps. Any other message calls for a check of the remote machine requirements.